# Design note: three places an organization controls personal connectors in Claude Tag

Personal connectors are tools on a member's own claude.ai account that Claude Tag can use for that member's requests in Slack channels. Admins have three kinds of control, and each one acts at a different point.

**What gets posted.** Review settings live on the **Personal connectors** tab under **Claude's access** at `claude.ai/admin-settings/claude-tag`. An admin manages personal connectors for the whole organization there, and the tab's settings apply to every workspace and channel. They concern which results Claude holds for the requester to approve before posting.

**What gets done.** Review acts on the result, after the tool has run. If Claude has already created a ticket, reviewing the result doesn't undo the ticket. To put a question in front of the action itself, an Owner sets the tool to **Always ask** in **Organization settings > Connectors** at `claude.ai/admin-settings/connectors`. Claude then asks the member before each use of that tool. The setting reaches beyond Slack: it applies wherever members use the connector in Claude.

**What is reachable at all.** No setting turns personal connectors in channels off for an organization, so an admin won't find a master switch on the **Personal connectors** tab. Keeping a service out of channels entirely means managing the connector itself in the organization's connector settings.

A quick mapping from goal to location:

| Goal | Where to act |
| :- | :- |
| Change which results are held for review | **Personal connectors** tab |
| Ask the member before each use of a tool | **Organization settings > Connectors**, as an Owner |
| Keep a service out of channels entirely | The organization's connector settings |